**I have a Python codebase built around `Anthropic()`. If we move to Claude Platform on AWS, do I have to learn a different set of methods?**

You don't. Once a Claude Platform on AWS client is constructed, you use it exactly as you would the regular `Anthropic()` client. Calls such as `client.messages.create(...)` and the beta methods under `client.beta.sessions.*` keep their shape, and model IDs stay bare, with no provider prefix. What changes is setup: in Python you construct `AnthropicAWS`, with the AWS region and workspace ID supplied through `AWS_REGION` and `ANTHROPIC_AWS_WORKSPACE_ID`.

```python
from anthropic import AnthropicAWS

client = AnthropicAWS()  # in place of Anthropic()
client.messages.create(
    model="claude-opus-5-6",
    max_tokens=1024,
    messages=[{"role": "user", "content": "Summarize SigV4 in one line."}],
)
```